**Why the same block keeps failing**

Logs from a Claude API agent on Claude Fable 5.2 may show one `thinking` block failing request after request. That pattern does not imply a new edit each time. A single rewrite of an earlier turn is enough, because it invalidates all the reasoning blocks positioned after it, and a block made stale this way fails whenever it is replayed. This is how preserved thinking behaves, the check that holds a block's `signature` against the conversation the client sent, on every model that has it.